**Custom skills: good candidates**

A custom skill, a folder of instructions that Claude loads when a task matches its description, pays off when Claude does a task for you repeatedly and you want it done the same way every time. The best candidates are tasks where you keep correcting Claude with identical instructions. Typical cases include:

- a report format your team uses
- a review checklist
- a multi-step procedure
- work that needs a reference file or a script to come out right